**Worked example: an order history MCP App on mobile**

A developer is building an MCP App, an interactive interface inside a Claude conversation, that shows a customer's orders. The first version renders forty rows inline in a vertically scrolling container. In Claude on a phone, the lower rows are cut off, because the host caps inline height and clips content beyond it.

The redesign splits the app into two presentations. The developer lists both modes that Claude offers, `inline` and `fullscreen`, in `appCapabilities.availableDisplayModes`, which the app sends in `ui/initialize`. The host replies with the modes it supports.

The inline view now shows the three latest orders and fits its content height, with no internal vertical scroll container. The full history needs a vertically scrollable viewport of its own, so a "View all orders" control asks for fullscreen presentation with `ui/request-display-mode`.

That control began as a small text link. The developer turns it into a thumb-friendly button of at least 44 x 44pt, the minimum tap target taken from the Apple HIG and Material guidelines, and spaces it away from nearby controls to prevent mis-taps. In the fullscreen view, the primary "Reorder" action sits in the lower portion of the screen, where a thumb reaches it.

Loading changes last. The inline spinner is replaced by a skeleton screen, a placeholder with three rows arranged like the real ones, so the swap to real orders is smooth. Spinners are discouraged for inline content because skeletons feel more native.